**`mcp_message` in the Anthropic Python SDK**

`mcp_message(message)` lives in `anthropic.lib.tools.mcp` and converts a Model Context Protocol (MCP) prompt message into Claude API message format. It is one of the client-side MCP helpers, used when you run the MCP client yourself. A prompt fetched with `get_prompt` carries its messages in `prompt.messages`, and the helper is applied to each one. The example assumes `client` is an `AsyncAnthropic()` instance and `mcp_client` is an initialized `ClientSession`.

```python
from anthropic.lib.tools.mcp import mcp_message

prompt = await mcp_client.get_prompt(name="my-prompt")
response = await client.beta.messages.create(
    model="claude-opus-5-6",
    max_tokens=1024,
    messages=[mcp_message(message) for message in prompt.messages],
)
print(response)
```